**`ant apply` is just for agent definitions, right? And I assume one file format fits everything it manages.**

Both assumptions need correcting. `ant apply`, a command of the Anthropic CLI `ant`, keeps six kinds of Claude Platform resources as version-controlled files:

- agents
- environments
- skills
- memory stores
- vaults
- deployments

The layout is not uniform either. Every resource kind has a file layout of its own, so a file written for an agent is not a template for a vault or a deployment. Look up the layout for each kind that you plan to put under version control before you write its files.